Every afternoon, Nadia at a courier firm asks an AI application to draft a shipment booking, then copies the details by hand into the carrier's system. She wants the application to make the booking itself.

What she needs is a tool in the Model Context Protocol (MCP). Tools are one of the three core primitives that an MCP server can expose. Each is an executable function that an AI application can invoke to perform an action, with file operations, API calls and database queries as typical cases.

The firm's developer wraps the carrier's API call in a tool on an MCP server. The MCP client inside the AI application finds it with `tools/list` and provides it to the model. When the model calls the tool, the client executes it with the `tools/call` method. Execution sets tools apart from resources and prompts, which are retrieved.